For months, a warehouse-scheduling copilot has run on Claude Platform, and it is now adding an Amazon Bedrock deployment. Its developer assumes he needs a second, AWS-specific routine for deciding which clients may keep retained conversations in storage they control.

He can reuse what he has. The eligibility check for Enterprise Frontier Safeguards (EFS) on Amazon Bedrock is the same as on Claude Platform. First, he fetches the ID of Anthropic's newest eligibility list through the Python SDK's beta namespace:

```python
import anthropic

client = anthropic.Anthropic()

page = client.beta.user_profiles.eligibility_lists.list(
    policy="efs_edc_20261119",
    limit=1,
)

for version in page.data:
    print(version.id)
```

The printed ID starts with `elst_`. He then downloads that list to his company's own systems and looks for the end customer, meaning the client, in it. The call above returns the list's ID and leaves that search to the platform.